**Q: Claude apps gateway is deployed on AWS and I'm about to try logging in for the first time. What redirect address does my identity provider's app need?**

Before the first sign-in, update the OAuth client's authorized redirect URI to `<public_url>/oauth/callback`. The `<public_url>` part is the `listen.public_url` value in `gateway.yaml`, the privately resolvable hostname that developers use to reach Claude apps gateway. With the sample value `https://claude-gateway.internal.example.com`, the redirect URI is:

```
https://claude-gateway.internal.example.com/oauth/callback
```

The worked AWS example uses Okta as its identity provider, but any OpenID Connect (OIDC) compliant provider works. That example shows customer-managed infrastructure and isn't a supported production deployment, so substitute your own hostname.